A busy stationery shop manager does not want advice on how to improve a notebook's product page. He wants text that he can accept with no rewriting. The catalog-listings skill of the merchant agent, in Anthropic's anthropics/commerce-agents repository, asks Claude for exactly that: a finished title or description that the operator can approve unchanged.

The proposed copy says three things: what the item is, who it is for, and what the listing record shows is notable. The skill also limits how far the copy may go. Claude is to make a strong claim only where an attribute in the record backs it, and to leave out a superlative with nothing behind it. If nothing in the notebook's record supports calling it the finest on the market, that phrase stays out of the proposal.